**Q: Which directory do tmux teammates start in with Claude Code? I always assumed it was wherever the shell last did a `cd`.**

That was the earlier behavior. Claude Code 2.1.325 (November 13, 2026) changed tmux and iTerm2 teammates to start in the session's folder rather than in the place where the shell last ran `cd`. The same change applied to new sessions created from the agents view that you open with ←. So if the shell moved into a subdirectory before a teammate or one of those new sessions was launched, it still begins in the session's folder.